To keep a serverless application's contract, frontend, backend, database and infrastructure in one repository, Anthropic's archived AWS re:Invent 2025 coding agent demo prescribes a monorepo for its sample project management app. Every resource is defined in an AWS CDK (Cloud Development Kit) stack. Data lives in a single-table DynamoDB design, requests pass through an API Gateway HTTP API to Lambda handlers, and S3 with CloudFront hosts the React single-page app. Zod schemas in a shared package set the API contract. The document laying out this architecture is `prompts/canopy/BUILD_PLAN.md`, the specification for Canopy.